With a `request_uri` in hand, the developer of a wedding-seating planner is unsure what to put in the link that takes the user to Claude. His first draft repeated the scope, `state` and `nonce`.

None of that belongs there. In sign-in with Claude (beta), a pushed authorization request has already delivered those values from the back end to `auth.claude.com`. The back end answers the user's click with a 302 redirect to `https://auth.claude.com/oauth/authorize`, and the query holds just `client_id` and `request_uri`. In Python:

```python
from urllib.parse import urlencode

AUTH = "https://auth.claude.com"

def authorize_url(par: dict) -> str:
    query = urlencode({"client_id": CLIENT_ID, "request_uri": par["request_uri"]})
    return f"{AUTH}/oauth/authorize?{query}"
```

`CLIENT_ID` is the app's client ID, and `par` is the dictionary saved from the pushed request. The `request_uri` lasts 600 seconds, and the redirect happens only if the pushed request succeeded.